A data engineer named Kwame gave Claude a long job in a busy Slack thread and hasn't heard back. He wants to know whether it is still running, but he worries that asking will interrupt it.

Claude Tag, Claude's Slack integration, has a command for this. Kwame sends it in the same thread:

```
@Claude !status
```

Claude answers with a note that only Kwame can see. The note says whether Claude is still working and for how long, and the check doesn't interrupt the work.

The note may say that Claude got disconnected. In that case Kwame simply @-mentions Claude in the thread, and it picks up where it left off. No restart is needed, which matters because `@Claude !restart` abandons whatever the session was midway through.